"How Cursor is pioneering new coding frontiers with Claude Opus 4," an on-demand webinar on claude.com, covers several technical subjects. It addresses how Cursor, the maker of an AI code editor, optimizes Claude's performance. It also goes through best practices for building AI agents and best practices on prompt engineering for coding, and it offers guidance on how to get the most from Claude Opus 4.